Hoping to save a round trip, an aquarium's web developer attaches two zipped plugin collections to one test request and gets `400`. Merging them into a single 45 MB file turns the failure into `413`.

The `validate_archive` endpoint of the Claude Enterprise Plugins API takes `multipart/form-data` with exactly one part. It returns `400` for any other body type, for an `archive` part that is missing, repeated, or not a file part with a file name, and for any extra form field. It returns `413` when the `archive` part or the declared body length exceeds 32 MB; the remedies are trimming the archive or validating the repository by URL, which works for public GitHub repositories. One request per collection, in the Python SDK:

```python
client = anthropic.Anthropic()

with open("marketplace.zip", "rb") as archive:
    report = client.organization.plugin_marketplaces.validate_archive(archive=archive)
```